A backend developer at a logistics firm, Tomás, is reviewing a pull request that upgrades the company's Anthropic library to its newest major release. The change touches only the dependency file, and he wonders whether the requests his service makes will be any different afterward.

They will differ in at least one respect. According to Anthropic's changelog, the new major versions of the client SDKs and of the ant CLI send API version 2026-10-21 by default. A client SDK is a language library for calling the API, and the ant CLI is the command-line tool. Since the new API version is the default, installing one of these major releases is enough for requests to carry 2026-10-21.

Tomás therefore reviews the pull request as a move to API version 2026-10-21, and he checks it against Anthropic's migration guide, which covers the upgrade.